**Reading a Managed Agents session's events from a terminal**

A developer who holds a Managed Agents session id and a Claude API key can watch that session's events from a shell with a single command. With the id stored in `SESSION_ID` and the key in `ANTHROPIC_API_KEY`, run:

```bash
curl https://api.anthropic.com/v1/sessions/$SESSION_ID/events/stream \
    -H 'anthropic-version: 2026-10-21' \
    -H 'anthropic-beta: managed-agents-2026-04-01' \
    -H "Authorization: Bearer $ANTHROPIC_API_KEY"
```

This `GET` request has no body. What it calls is the beta Stream Events endpoint, whose response is a stream of server-sent events.